**Which field in the tool definition flags a tool as async?**

There isn't one. In the Claude API, on models that support async tools, a custom tool's definition says nothing about being async. Your application decides call by call, by answering with a running result (a `tool_result` with `"status": "running"`) or not.

That leaves the policy up to you. A tool that's always slow can get a running result on every call. A tool with uneven timing can be given a few seconds, with a running result sent only if it hasn't finished by then. You can also hand the choice to Claude by adding an input of your own to the tool, such as `run_in_background`.